Priya leads a regional sales team and has to decide which deals get attention this quarter. Her reps have more accounts than time, and she also wants to know where selling jointly with a partner could help. She would rather work it out inside her Claude conversation than export reports.

The Crossbeam listing in the Claude marketplace names uses that match her goals. It says the Crossbeam MCP Server, which gives Claude access to partner and account data, can be used to "enrich AI responses with real-time ecosystem context, power smarter prioritization, and uncover co-sell opportunities without leaving your conversation." Prioritization covers her ranking question, and co-sell opportunities cover the joint selling. Priya gets there by choosing "Add to Claude" on the Crossbeam plugin page, which connects her Claude workspace to Crossbeam.